**Q: Does Anthropic publish anything in Swift that plugs into Apple's own language model framework, or do I have to write the networking glue myself?**

Anthropic publishes a Swift package for this, called Claude for Foundation Models, at `https://github.com/anthropics/ClaudeForFoundationModels`. It adds Claude to Apple's Foundation Models framework as a server-side language model, which means your app works through Apple's framework while the model itself answers from the Claude API instead of running on the device. The package is in beta. It needs one of the OS 27 betas (iOS 27, macOS 27, visionOS 27, or watchOS 27) and Xcode 27 beta, because those OS releases are the ones whose framework supports server-side language models.